Matching on error text is how an invoice-coding service currently decides whether a 429 from Claude's Messages API should page the billing owner or simply wait. A structured field does the job instead. When the organization has reached its tier's monthly spend cap, `error.details.error_code` is `enforced_spend_limit_reached`:

```json
{
  "type": "error",
  "error": {
    "type": "rate_limit_error",
    "message": "You have reached your API usage limits: your organization has crossed its monthly API usage threshold, set based on your organization's API tier. You will regain access on 2026-09-01 at 00:00 UTC.",
    "details": { "error_code": "enforced_spend_limit_reached" }
  },
  "request_id": "req_018EeWyXxfu5pfWkrYcMdjWG"
}
```

The `error.type` value can't separate the cases, since an ordinary rate limit also uses `rate_limit_error`. On the Messages API, the service should branch on the error code. The message remains useful in the alert, because it states the date, at 00:00 UTC, when access will be regained.